**`prompt-audit` output is not always shorter**

The `prompt-audit` subcommand of the `claude-api` skill audits instructions, skills and tool descriptions that were written for older models. It is one way to trim Claude API input, but a reduction is not guaranteed: it can lengthen a tool that is under-described. Its diff is therefore timed in the same way as any other latency change.